**I'm new to this and trying to get the big picture. What kinds of things can Maryland Community Compass help with once it's added to Claude?**

Maryland Community Compass, the State of Maryland's free neighborhood development platform, covers four areas. Find Funding gathers federal, state, and philanthropic programs such as grants, loans, tax credits, and technical assistance. Site Feasibility evaluates individual parcels against federal, state, and local datasets and includes zoning ordinance text. Community Plans holds published comprehensive, small-area, and neighborhood plans that you can search inside. Neighborhood Insights supplies metrics at the census-tract level, with state and county medians for comparison. Claude reaches these areas through the read-only tools on the platform's MCP server.